**Listing API keys for one workspace: is the filter now `scope`?** I saw that `workspace_id` went away on keys in the Claude Admin API.

The filter is still `workspace_id`. API version `2026-10-21` removed the response field of that name from API keys and put `scope` in its place, but the `workspace_id` filter on the API key list endpoint is unchanged. You send `workspace_id` and read `scope.workspace_id` back. Rate limits follow the same pattern: the `group_type` query parameter on the rate-limit list endpoints keeps its name, while the response field became `group.type`. A blanket find-and-replace would wrongly change these two request inputs, so edit only the code that reads responses.